**Why `/compact` sent from another session does nothing**

If Claude in one Claude Code session writes `/compact` in a note to a second session, the second session doesn't compact. The characters are delivered as ordinary text, as is any other command inside the note. Work that the recipient Claude does in response is also bounded: each tool call is checked against the recipient session's own permission mode and rules. Both behaviors are built-in limits on incoming messages in cross-session messaging.